**Working with impressions and queries in Bitmovin Observability**

Querying Bitmovin Observability data from Claude is handled by `observability_query` and two related tools, `observability_queryGroupBy` and `observability_queryTotal`. Impressions have a separate set of three, whose names point to fetching them (`observability_fetchImpressions`), analyzing one (`observability_analyzeImpression`) and getting an overview (`observability_getImpressionOverview`). Both sets belong to the Bitmovin connector, the Claude marketplace integration for the Bitmovin platform.